Included API credits that a Claude Max, Ultra, or Team plan has already delivered remain usable until they expire, even if the plan is canceled, refunded, or downgraded to an ineligible plan such as Free or Pro. What changes is the supply, because new credits stop when the plan ends. The expiry date for the remaining amount is shown in the **Promotional credits** section of the Claude Console Billing page, and unused credits don't roll over.